A comic-book publisher's developer is about to copy the sandbox definition from the lettering-check agent, rename it and hand the copy to a new agent that tallies page counts. Both work on uploaded files with the same network limits.

The copy is unnecessary. Claude Managed Agents separates the agent config, which holds tools, skills, model and system prompt, from the environment config, which describes the sandbox. An environment does not belong to a single agent; environments are shared across agents. The first question when adding an agent is therefore whether an existing environment already fits.

Here it does, so the page-count agent can run in the lettering agent's environment. The thing to check is networking: every external host that the new job needs must be reachable. If the new agent declared an MCP server under `limited` networking, the environment would need `allow_mcp_servers: true` or the server's domain in `allowed_hosts`.